A quality manager likes the clean look of the reports coming out of the Claude for Manufacturing plugin. He wonders whether the corrective-action paperwork going to a customer will be given the same fonts and panels.

It will not. The plugin's house style, `shared/artifact-style.md`, says: "Do not house-style a controlled document." Controlled documents are those with a plant-specific or customer-specific shape, and the rule names four: an NCR (a nonconformance write-up), an 8D, a quote and a supplier RFQ package. Each uses the plant's or the customer's template, whose shape is captured by the `onboarding` skill.

The style explains why with his own case: a quality manager's 8D goes to a customer against a contractual format, so house styling it "would be wrong, not nicer." The house look is for reports, dashboards and ranked analyses.